**Q: Is there a command that shows all the pages Claude Code has published for me?**

Yes, run `/artifacts` inside Claude Code. Those published pages are called artifacts (live, interactive web pages on claude.ai), and the command lists two kinds: the artifacts you own and the ones other people have shared with you. So a dashboard you asked Claude to build and a pull request walkthrough a teammate shared can both turn up in the same list.

Anything belonging to the session you're working in comes first, grouped under the heading **This session**. From the list you can select an artifact and open it, attach it to the session, or copy its link.